The Claude for Nonprofits plugin, a set of skills and integrations that Anthropic pre-installs for verified nonprofits, includes an area called "your team" and an area for fundraising. The "your team" skills cover job posts and interview guides, new-hire onboarding, HR policy answers and board recruitment. The fundraising skills cover funder and grant research, proposal writing, grant reporting, and donor and funder relations.